**Measuring how far a pixel is from the pointer**

To brighten pixels close to the cursor, a backdrop shader in a Claude Code mod computes the distance between the current pixel (`pixel.point`) and a pointer (`pointer.at`). Writing one minus the other yields the x and y differences in points, but the type that comes back is an ordinary number. Before passing it to `length`, restore its position type with `vec2()`. Such shaders run under the `Shader` element in the Desktop app's Code tab on Claude Code v2.1.326 or later.

```typescript
const distance = length(vec2(pixel.point - pointer.at))
```